Hidden instructions in a ticket can be enough to produce a high-risk session, as the Claude Managed Agents risk detection example shows. There the remedy has two parts: switch off every tool the agent has no need for, then deal with sessions that already exist, because those retain their original tools. The agent in that scenario is a support triage agent.